Before adding a slow cleanup script that runs whenever he cuts Claude off mid-turn, a backend developer has two worries: whether it will make him wait, and whether it catches every case.

In Claude Code v2.1.335 or later, the script belongs on the `Interrupt` hook event, which runs when an interrupt such as `Esc` ends Claude's turn in the main conversation. He does not have to wait for it, since he can send his next prompt while the hook runs. Its default `timeout` is 30 seconds, which his script should fit within unless he sets another value.

It does not catch everything. The `Interrupt` hook doesn't run while Claude Code is exiting, and it doesn't run when he interrupts the turn by sending queued messages with `Ctrl+Enter`. His cleanup script will not be triggered by this event in those two situations.